Deciding what counts as agreement among structure predictors has to happen before the results are seen, and the same criterion then applies to every designed binder. One such criterion: each independent predictor that was run, at least one of them kept out of selection, recovers the designed pose at DockQ ≥ 0.49 while its interface confidence lies in the positive controls' range. A check of this kind loses its independence as soon as it is used to select designs. Anthropic's binder-gauntlet skill gives Claude this instruction as check A4, the consensus rule.